Halfway through setting up Claude Desktop for a marketing agency, Jonas reaches a field that asks for a workspace identifier. He has the Google Cloud project ID but no idea where this second value lives, and he can't open the console where he expects to find it.

Jonas is connecting Claude Desktop on 3P, the desktop app configured for third-party inference, to Claude Models on Google Cloud (Anthropic managed), the Claude API operated by Anthropic and billed through Google Cloud. The value he needs is the Claude workspace ID. It is found by opening the Claude Console from Google Cloud and going to **Settings > Workspaces**.

Opening the Claude Console takes a role such as `roles/claude.admin`. Jonas doesn't hold such a role, so he asks the colleague who does to look up the ID, and he enters it in the **Claude workspace ID** field.